**Q: Quick check: default server-side retention for enterprise deployments is 30 days, per Anthropic's Zero Trust for AI Agents guide?**

Correct. The guide states that for enterprise deployments, server-side retention defaults to 30 days. The figure is given as a default, and it is stated for enterprise deployments specifically. It appears in Phase 7 of the guide's agent implementation workflow, which covers safeguarding agent memory, under the heading on context retention policies, the rules that limit how long sensitive context persists. For more information, the guide links to pages on data usage and checkpointing.